Wanting to remember why he allowed a command, Olu adds a short note above the line in his Claude Code preferences file. The next morning Claude Code greets him with an error dialog about that file.

Claude Code settings files are strict JSON. A `//` comment is a syntax error, and so is a trailing comma after the last item. Claude Code reports such a file as a Settings Error at the next start. In an interactive session the dialog lets him fix the file with Claude's help, exit, or continue without the broken settings.

Olu deletes the note and checks the commas:

```json
{
  "permissions": {
    "allow": [
      "Bash(npm run lint)"
    ]
  }
}
```

After saving, he runs `/status` inside Claude Code to confirm that the file loaded. The `Setting sources` line lists the sources in use, such as `User settings`.